**I've never heard of the AI Fluency Framework. Can I jump straight into the educators course and pick it all up there?**

You would get only a light treatment of the basics. "AI Fluency for educators" on Claude Academy covers the foundational AI Fluency concepts briefly, because its focus is applying the framework to teaching. For deeper understanding, participants should complete the earlier course, "AI Fluency: Framework & Foundations," before beginning the educator-focused one. As someone new to the framework and its 4Ds (Delegation, Description, Discernment, and Diligence), take "AI Fluency: Framework & Foundations" first and "AI Fluency for educators" second.